**Q: I'm new to this. What does the claude-api skill actually know that makes my Claude API code better?**

It holds the practical details that decide whether Claude API code works well. Anthropic gives three examples: choosing which agent pattern suits a particular job, knowing which parameters change from one model generation to the next, and knowing when prompt caching should be applied. Anthropic says that having this knowledge in the skill leads to four results: fewer errors, better caching, cleaner agent patterns, and smoother model migrations. Those outcomes are Anthropic's own description of the benefit.